**Can I predict when a Managed Agents session will hit its cap by tracking each thread's cost and totaling them myself?**

Use the session's figure for that. In Claude Managed Agents (beta), thread retrieval responses do carry `list_cost` and `active_seconds` on each thread's own `usage`, priced for that thread. List cost is consumption priced at public list rates.

Those per-thread values don't sum exactly to the session's `list_cost`, for two reasons. Each one is rounded independently, and they exclude the session's running-time cost. The budget is enforced against the session-level figure, so compare the session's `usage.list_cost` with `max_list_cost` to judge how close the pause is. The thread figures show what each individual thread consumed.